Finding a Zoom Contact Center API endpoint starts with knowing which of 25 tags it sits under. Among them are Users, Teams, Roles, Skills, Agent Statuses, Routing Profiles, Queues, Flows, Inboxes, Regions and Operating Hours. Others are Engagements, Call Control, Messaging, SMS, Campaigns, Dispositions, Notes and Recordings. The rest are Address Books, Asset Library, Variables, Logs, Reports V2 (CX Analytics) and Reports (Legacy Reports). The full set is indexed in `contact-center.md`, the Contact Center reference of the Zoom plugin for Claude.